**`is_remote` in Claude Code Usage Report records**

`is_remote` is a boolean on each record of the Claude Code Usage Report, which the Claude API returns from the beta endpoint `GET /v1/organizations/usage_report/claude_code`. It states whether the usage came from remote Claude Code sessions, such as Claude Code on the web. Remote usage and local usage are not merged into one record; the report lists them as separate rows.

```json
"is_remote": false
```